The default prompt cache lifetime in the Claude API is a 5-minute window that opens when a request writing or reading the entry starts. The end of the response plays no part in the count, so generation time uses up the window. After a response that streams for 4 minutes, a follow-up request on the same cached prefix must start within about 1 minute of that response completing. Every use of the cached content refreshes the entry, and the refresh carries no additional cost.